A knitting pattern shop rewrites old instructions in clearer language through a bulk Claude job. Its owner wants a tally afterwards: how many patterns came through, and what happened to the others. The PHP developer has so far sorted outcomes into "worked" and "something else".

The Message Batches API is more precise than that. In the Claude PHP SDK, each result entry reports its outcome in `$entry->result->type`, which has four values: `'succeeded'`, `'errored'`, `'canceled'` and `'expired'`. A counter per value gives the owner the full picture:

```php
$tally = ['succeeded' => 0, 'errored' => 0, 'canceled' => 0, 'expired' => 0];
foreach ($client->messages->batches->resultsStream($batch->id) as $entry) {
    $tally[$entry->result->type]++;
}
```

Note the single `l` in `'canceled'`; a comparison against `'cancelled'` would never match. To list the patterns that fell outside `'succeeded'`, the loop can also record `$entry->customID`.